**Uploads only from `/task/uploads`, with approval first (Python)**

The goal is a Claude browser agent that uploads from one folder, has `/task/downloads` as its download directory, keeps download paths out of the state report, and consults your approval logic before calls run. In the Python SDK's browser toolset (beta), a driver implementing `file_upload` gets there like this:

```python
from anthropic.tools.browser import BetaLocalFilePolicy

browser = MyBrowser(
    backend,
    configs={"file_upload": {"enabled": True}},
    confirm=make_confirm(),  # your function; returns the approval callable
    url_policy=url_policy,   # your check on navigate URLs
    file_policy=BetaLocalFilePolicy(
        upload_roots=["/task/uploads"],
        download_dir="/task/downloads",
        expose_download_paths=False,
    ),
)
```

Leaving out `confirm` makes the constructor raise a configuration error. A remote browser with its own filesystem gets no protection from `BetaLocalFilePolicy`.